How far does an encryption key failure reach in a Claude API organization? The organization webhook event (beta) won't say, since one customer-managed key may serve several workspaces and the event mentions none of them. The failure email helps only partly, because its list of recently refused workspaces can be incomplete. Build the list yourself: request your workspaces with `include_default=true` and compare each one's `external_key_id` with the key ID from the event.